**I signed into Claude Code with a Console API key and `/fast` says "Fast mode unavailable during evaluation. Please purchase credits." Do I need to turn on usage credits like subscribers do?**

No, usage credits belong to subscription plans, and Claude Console accounts don't use them. A Console organization pays for fast mode per token, together with the rest of its API usage, and it has to be a paid organization.

The message means your organization is on the Console's free Evaluation plan. Purchase credits in your Console billing settings and the message clears. Other conditions can still apply afterward: Opus 5 needs provisioned fast mode access, and Fable 5.2 or Opus 5.5 depends on your usage tier.